Prompt cache writes on the Claude API are priced as a multiple of the model's input token price. In the Claude Cookbook cost optimization notebook's snapshot of August 9, 2026, which is subject to change, a 5-minute write costs 1.25 times the input price and a 1-hour write costs 2.00 times. In this Python expression, `w5m` and `w1h` are the two token counts, `p["in"]` is the price per million input tokens, and `m` is 1,000,000:

```python
w5m * p["in"] * 1.25 / m + w1h * p["in"] * 2.00 / m
```